**The `actor` field of an Academy Enrollment**

`actor` is a nested object that identifies the member whose Claude Academy enrollment a record describes:

```json
{
  "email_address": "user@example.com",
  "type": "user_actor",
  "user_id": "user_01WxYzAbCdEfGhJkMnPqRsTu"
}
```

Check `actor.type` before reading the other fields, because other types can be added. The field appears in Claude API responses from `GET /v1/organizations/academy/enrollments`. That endpoint needs an Admin API key with the `read:academy` scope and is for Claude Enterprise organizations only, not Claude Platform (Claude Console) organizations or those with HIPAA readiness enabled.